`anthropic-java-core`, the artifact holding the core logic of the Anthropic Java SDK, is published with a configuration file that contains keep rules for ProGuard and R8. These rules are the reason the SDK remains usable with both tools even though it relies on reflection. ProGuard and R8 should find and apply the published rules automatically. Copying the keep rules by hand is also possible if that becomes necessary.